Whether Claude is reached through Google Cloud (Claude Models on Google Cloud, in its Google managed or Anthropic managed form), Microsoft Foundry, Amazon Bedrock including bedrock-runtime, Claude Platform on AWS, or the Claude API directly, tool input can be streamed as it is written, unbuffered and unvalidated. Each of these platforms offers this as a stable feature called fine-grained tool streaming.